**What learners build in AI Fluency for Scientists (beta)**

AI Fluency for Scientists (beta), a course on Claude Academy, has learners produce three things. The first is a workspace where Claude already knows their research, so they can stop explaining it. The second is an agent that finds the new papers in their field and reports to them every week. The third is a five-task benchmark that shows whether a new model is better at their work.